**Worked example: a water-logging widget made by Claude on an iPhone**

Suppose someone on the Max plan, with an iPhone on iOS 26.4, has asked Claude in a chat for a Home Screen widget that logs glasses of water. Such widgets are a beta feature of the Claude mobile app. Three questions come up after the widget exists.

*Can a glass be logged without going to the Home Screen?* Yes, on this device. A December 21 update to Claude's December 14, 2026 changelog entry announced that iPhone and iPad users could put a widget on the Lock Screen and trigger its main action from Control Center, a Lock Screen button, or the Action button. Here the main action is logging a glass of water.

*What if this widget has no Lock Screen version, or no control?* The user asks Claude to add the missing one. That option applies on iPhone and iPad.

*Does the widget affect the plan's usage?* It does when it asks Claude. After the user allows access, a widget can ask Claude and can use a connector or websites, whether the Claude app is open or closed. A request from the widget to Claude counts toward the user's usage limits first. It then uses credits, on the condition that the user has credits turned on.